**Q: We use Claude in Excel and Outlook through the Microsoft add-in. Can it go through our own cloud setup rather than Anthropic's API?**

Yes, and the anthropics/financial-services repository includes tooling for it. The directory `claude-for-msft-365-install/` is admin tooling for firms that run Claude inside Excel, PowerPoint, Word and Outlook via the Microsoft 365 add-in. It provisions the add-in against the firm's own cloud instead of Anthropic's API.

Three kinds of destination are named: Vertex AI, Bedrock, or an internal LLM gateway. The tooling is aimed at an IT admin and ships as a Claude Code plugin. It is separate from the agents and vertical plugins that make up the rest of Claude for Financial Services.